When a Claude Managed Agents agent has to work on code hosted on GitHub, the repository is attached at session creation. The Python example below mounts the `main` branch at `/workspace/repo` and reads the token from the `GITHUB_TOKEN` environment variable. The attachment is a `resources` entry of type `github_repository`, passed to the beta method `client.beta.sessions.create` along with an existing agent and environment.

```python
import os

session = client.beta.sessions.create(
    agent={"type": "agent", "id": agent.id, "version": agent.version},
    environment_id=environment.id,
    resources=[{
        "type": "github_repository",
        "url": "https://github.com/owner/repo",
        "mount_path": "/workspace/repo",
        "authorization_token": os.environ["GITHUB_TOKEN"],
        "checkout": {"type": "branch", "name": "main"},
    }],
)
```